**Which ID to answer when Claude's code calls a tool**

A paused programmatic tool calling response on the Claude API shows two IDs for a call. The feature, which needs `code_execution_20260120` or a newer code execution version, has Claude invoke your tools from a script:

```json
{
  "type": "tool_use",
  "id": "toolu_def456",
  "name": "query_database",
  "input": { "sql": "<sql>" },
  "caller": { "type": "code_execution_20260120", "tool_id": "srvtoolu_abc123" }
}
```

`srvtoolu_abc123` identifies the code execution run, while `toolu_def456` identifies the call awaiting your data. Your answer references the call, so that second ID goes in the `tool_use_id` field of a `tool_result` block:

```json
{ "type": "tool_result", "tool_use_id": "toolu_def456", "content": "[{\"customer_id\": \"C1\", \"revenue\": 45000}]" }
```